A DevOps engineer has his servers start the coding agent through a company wrapper, and he wonders whether it is why users can't continue earlier conversations.

Claude Desktop calls this a launcher, and its `main.log` can answer him. In the device's logs directory, for a Linux or macOS SSH host, he reads the last word of the newest line containing `[SSH] Whether conversations on <host> may be resumed here:`. Before 18.19841.0, the line contains `[SSH] Whether Claude Code on <host> goes to Amazon Bedrock and is held to it:`.

The endings `install_lacks_launcher`, `host_goes_by_launcher` and `launcher_file` mean that the host has a launcher that locates Claude Code itself. `launcher_not_told` means that the host's managed settings can't be read, the launcher they name can't be used, or the host gave no answer about it.